**One thread and one set of objects per user**

An application serving many users should build a separate thread for each person, with fresh objects that no other user's thread shares. The reason is that an edit made to a shared object can reach requests sent later, even ones sent by an automatic resume. This follows from how message threads work in the Anthropic TypeScript SDK: the beta `client.beta.messages.thread(...)` holds on to the objects passed to it without making copies.